**Boundaries in the launch-your-agent interview**

The launch-your-agent skill, a Claude Code skill in Anthropic's GitHub repository anthropics/launch-your-agent, interviews a technical founder and turns the answers into a Claude Managed Agents configuration. Question 6 asks, "What must it never do?"

Two boundaries are settled as quiet defaults, without discussion. The first is the iteration bound. The Outcome, which defines what "done" looks like, carries `max_iterations` (default 3), and this is the built-in stop condition. The second is the set of behavioral never-dos, such as "never contact anyone" or "never present guesses as facts", which become lines in the agent's `system` prompt. Claude is told to mention once that a run costs cents and to include no spend-limit step.

Any other concern counts as hardening and stays out of v0, the first launched version. The skill records it under Next directions with the exact mechanism, so that the founder can apply it after the session.

A request to touch only certain sites or APIs involves two separate controls, usually both. The web tools are limited by `allowed_domains` (or `blocked_domains`) on the `web_search` and `web_fetch` entries of the toolset's `configs`. The sandbox itself (bash, curl, SDKs) is limited by environment `networking: limited` plus `allowed_hosts`, along with `allow_mcp_servers` and `allow_package_managers`. Environment networking does not govern the web tools.

A request to be asked before commands run or posts go out maps to the permission policy `always_ask` on `bash` or on the relevant `mcp_toolset`. MCP already defaults to ask, and the policy needs an interface that surfaces confirmations. A worry about the agent rewriting reference docs is answered with a memory store attached `read_only`, and compliance or data-residency concerns map to a self-hosted sandbox environment on the founder's infrastructure.